Every morning a customer service department at a furniture retailer runs hundreds of support tickets through Claude for one-paragraph summaries, and agents also ask it for first-draft replies. The Claude Enterprise admin notices that this simple, repetitive work eats a noticeable share of the organization's shared consumption.

This is the kind of workload where the admin should evaluate Claude Haiku. Haiku is the low-token-intensity model, suited to simple lookups, summaries, fast responses and high-volume, lightweight automation. For high-volume, low-complexity workflows such as summarizing support tickets or generating first-draft emails, it can significantly reduce consumption.

The step is an evaluation, not an automatic switch: the admin checks whether Haiku is a better fit for these tickets and drafts. If it is, she can make it the support role's default under Organization settings > Roles > select a role > Models tab.